Which model does the feature use, which provider does it call, what system prompt and tools does it send, and does it return text, JSON, a tool trajectory or a file? An eval builder for a Claude app needs those answers early. They come from reading the piece of code where user input goes in and the meaningful output comes out. That code, whether a function, an endpoint or a script, is called the flow's entry point.